**An artifact approval that lasts for a single request**

Some approvals to read an artifact (an interactive page that Claude Code published to claude.ai) are good for one request only. A session in auto mode may never show you this question, since the classifier is able to allow or block the read itself. Claude Code raises it ahead of an Artifact tool read when it's unable to confirm either the artifact's maker or the network setting of a cloud session, the case of an unconfirmed owner or network setting.